Half the fast-speed price of Claude Fable 5.2 or Claude Mythos 5.2 ($16 USD in, $80 USD out per million tokens) buys the same volume on Claude Opus 5.6 or Claude Opus 5.5, which charge $8 and $40. Claude Opus 5 lands between them with $10 for input and $50 for output. A final cost also reflects the data residency multiplier and prompt caching multipliers, and Google Cloud decides the prices on Claude Models on Google Cloud (Google managed). These figures make up Claude fast mode pricing.